After your own lookup returns a snippet about rate limits, it can ride along with the user's question in one Claude API message and be cited. The C# SDK needs the snippet's origin, title, text and an enabled citations setting, all set on a `SearchResultBlockParam` placed in the message's content list.

```csharp
Content = new List<ContentBlockParam>
{
    new SearchResultBlockParam
    {
        Source = "https://docs.example.com/api",
        Title = "API Reference",
        Content = [new() { Text = "Rate limit: 1000 requests per hour." }],
        Citations = new() { Enabled = true },
    },
    new TextBlockParam { Text = "How many requests can I make per hour?" },
},
```